`order_by` picks the sort field on the Claude API's `GET /v1/organizations/analytics/connectors` (Get Connector Usage; Claude Enterprise plan, `read:analytics` scope). It accepts `connector_name`, which is the default, `distinct_user_count`, `read_call_count`, `unclassified_call_count` or `write_call_count`. An unsupported value returns 400. The three fields `read_call_count`, `write_call_count` and `unclassified_call_count` also return 400 when the requested dates include a day before 2026-05-29.

```
GET /v1/organizations/analytics/connectors?date=2026-06-10&order_by=write_call_count
```